**What happens inside my click handler, in order, when the Sign in with Claude button uses a pushed authorization request? I'm fairly new to back-end work.**

Run the same sequence every time someone clicks:

1. Generate a new `state`, `nonce` and PKCE code verifier, then POST the pushed authorization request (PAR) to `https://auth.claude.com/v1/oauth/par`.
2. Check the result. On an error, stop and leave the browser unredirected.
3. On success, save `state`, `nonce`, the code verifier and the returned `request_uri` in that user's session.
4. Redirect the browser to Claude's authorize page.

In Python with httpx, the check in item 2 is one line after the POST:

```python
response.raise_for_status()  # on an error, do not redirect the browser
```

A second click gets its own push with its own values. Sign in with Claude is in beta, and its endpoints may change.